**Q: T. Rowe Price Labs: what is it?**

T. Rowe Price Labs is the enterprise AI and data innovation hub of T. Rowe Price, a global investment management firm. Under the firm's AI leadership model, Labs is charged with evaluating and scaling AI across the firm. T. Rowe Price announced that model in August, before it and Anthropic announced the expansion of Claude across the investment organization on September 10, 2026. The same model places AI leaders inside Investments and Global Distribution, and the firm's use of Claude, Claude Cowork, and Claude Code runs under it.